# Questions and answers: getting an MCP server ready for the Anthropic Directory

These answers reflect the build-mcp-server skill, which Anthropic publishes in the mcp-server-dev plugin to guide Claude in building Model Context Protocol (MCP) servers with developers.

**What should be checked before submitting?**
The skill says to run a pre-submission checklist before the server goes to the Anthropic Directory. Prompt-injection rules, name limits, required annotations and the read/write tool split are the topics it lists.

**Where are the review criteria published?**
The link given for the checklist is https://claude.com/docs/connectors/building/review-criteria.

**Is the server the only thing worth shipping?**
The skill instructs Claude to recommend a plugin as well, one that wraps the MCP server with skills. Its observation is that most partners ship both, and it links to https://claude.com/docs/connectors/building/what-to-build.

**Which file helps with tool descriptions?**
`references/tool-design.md` covers how to write tool descriptions and schemas that Claude understands well. The skill points out that tool schemas land directly in Claude's context window.

**Where is authentication covered?**
OAuth, CIMD, DCR and token storage patterns are the subject of `references/auth.md`.

**What tracks details that depend on versions?**
Version-sensitive claims are recorded in a ledger, `references/versions.md`, which is meant to be checked when updating.